A support bot whose answers must always rest on the current knowledge base needs its search step to execute on each question. With the Anthropic Python SDK and claude-opus-5, the request can compel Claude to call the custom tool `search_knowledge_base`, which returns `search_result` blocks for Claude to cite. The parameter of `client.messages.create` that forces the call is `tool_choice`, set like this:

```python
tool_choice={
    "type": "tool",
    "name": "search_knowledge_base",
    "disable_parallel_tool_use": True,
}
```